`openshell policy update` changes the network rules of an existing NVIDIA OpenShell sandbox, whether that sandbox is running or stopped. The self-hosted sandbox demo in anthropics/claude-quickstarts (`managed-agents/self-hosted-sandboxes/openshell`), which runs each Claude Managed Agents session in its own OpenShell sandbox, uses the command to open one extra host to curl and later close it. In both lines below, `$sandbox` holds the sandbox's name.

```sh
openshell policy update "$sandbox" \
  --rule-name example \
  --binary /usr/bin/curl \
  --add-endpoint example.com:443:read-only:rest:enforce

openshell policy update "$sandbox" --remove-rule example
```

The first command lets curl reach example.com, and the second takes the rule named `example` out.